**I'm a solo developer on Pro. I figured I'd need to be accepted as a partner before Anthropic would look at my plugin. Where do I apply?**

You don't need to apply anywhere. Anyone on a paid Claude plan can submit a plugin to Anthropic's directory without joining a partner program first, so your Pro plan is enough. Submit from the developer portal at https://claude.ai/directory/manage.

The rule differs for organizations: on Team and Enterprise plans, an Owner submits the plugin, so a member who built it hands that step to an Owner. Before submitting, run `claude plugin validate` on the plugin folder in Claude Code, then select **Validate** in the portal, which runs every validation check.